During a pull-request review for an energy-bill explainer, one engineer has added a prerelease flag to every Claude call "to be safe." The reviewer asks which calls require it, now that some utilities pay for their own usage.

The feature involved is Linked billing, which lets a customer's Claude organization pay for an app's usage. Its listed platform is the Claude API, where it is available in beta. The beta header value is:

```
user-profiles-billing-2026-10-01
```

The test is whether a request sends `billing_policy`. Requests that send `billing_policy` need the header, and other requests don't. The reviewer can ask for the header to be set in the code path that adds `billing_policy` and leave the explainer's remaining Claude API calls as they were.